`fields.json` is the file that the pdf skill's FORMS.md (anthropics/skills repository) uses to describe what to write on a non-fillable PDF form. It has a `pages` list, giving each `page_number` and the page dimensions, and a `form_fields` list. Each form field holds `page_number`, `description`, `field_label`, `label_bounding_box`, `entry_bounding_box` and `entry_text`. In the sample entries, a text field's `entry_text` carries `text` and `font_size`, and a checkbox is marked with `{"text": "X"}`.

```json
{
  "pages": [
    {"page_number": 1, "pdf_width": 612, "pdf_height": 792}
  ],
  "form_fields": [
    {
      "page_number": 1,
      "description": "Last name entry field",
      "field_label": "Last Name",
      "label_bounding_box": [43, 63, 87, 73],
      "entry_bounding_box": [92, 63, 260, 79],
      "entry_text": {"text": "Smith", "font_size": 10}
    }
  ]
}
```